A release is stuck on Friday afternoon. The **Claude Approvals** check on Mei's pull request is waiting for a former teammate who can no longer approve. A custom classifier with `reviewers` in its `tools` list added him, because its prompt still names his login. In Claude Approvals (public beta, Team and Enterprise plans), the check can wait for reviewers added this way when a rule that applies reads the classifier's answer.

The fix has three steps, in order. First, Mei merges a change to the classifier's prompt, in `def.yml` or `prompt.md`, so that it stops adding that person. Next she allows five minutes. Then she posts this comment on the stuck pull request:

```
@claude approvals rerun
```